**Q: My CI fired one Claude Code scheduled task 30 times through its API trigger this hour, and now Run now fails too. Aren't those counted separately?**

Not at the task level. Each scheduled task allows 30 starts per hour in a single count shared by three actions: **Run now**, API fires (HTTP POSTs to the task's own endpoint), and setting a one-off task to run again. Your 30 API fires used up that count, which is why **Run now** fails on the same task.

Over the limit, the action fails until the limit resets, and there is no overage. Cloud scheduled tasks in Claude Code are in research preview, so the limits may change.